**How do I know if a particular 500 can be retried?**

*Some of my teammates say always, others say never. This is for a Claude Compliance API integration.*

Neither blanket rule is correct. For 500 Internal Server Error, the decision depends on the response itself: the `x-should-retry` header determines whether to retry, so check it before sending anything again. Make sure that your HTTP layer passes response headers up to the retry logic, since a handler that sees only the status code cannot make this decision. A value of `false` means no retry.

The same header also limits retries for 502, 503, 504 and 529. If a 500 needs to go to support, include the value of the `request-id` header.